A field technician at a solar installation company leaves a laptop on a train while still logged in to Claude. The developer of the company's lost-equipment form has been removing such employees from the Claude Enterprise (claude.ai) organization and inviting them again afterward.

A lighter step exists in the Claude Enterprise Admin API. `POST /v1/organizations/users/{user_id}/sign_out` signs the member out of Claude on every browser and device while leaving them in the organization. It fits a lost or stolen device, a security incident, or an investigation before deciding on removal.

The endpoint is in beta and needs an Enterprise Admin API key with the `write:members` scope. Requests carry the header `anthropic-beta: admin-user-sign-out-2026-10-08`, which the Python SDK adds:

```python
client = anthropic.Anthropic()

user = client.beta.organization.users.sign_out("user_01AbCdEfGhIjKlMnOpQrSt")

print(f"id: {user.id}")
```